`client.beta.messages.create` is the Python method a chat loop calls on every turn to use compaction, the beta Claude API feature that summarizes earlier context server-side. Each call sends the beta flag, the edit setting and the accumulated `messages`:

```python
response = client.beta.messages.create(
    betas=["compact-2026-01-12"],
    model="claude-opus-5-6",
    max_tokens=16000,
    messages=messages,
    context_management={"edits": [{"type": "compact_20260112"}]},
)
messages.append({"role": "assistant", "content": response.content})
```

No trigger value appears, because compaction fires automatically at the default of 150K input tokens. It works on Fable / Mythos 5/5.1/5.2, Opus 4.6+ and Sonnet 4.6+.